**Q: My understanding is that Trepp is still adding to TreppMCP and expects existing workflows to keep working. Have I got that right?**

Yes, that matches what Trepp says. On the Claude marketplace listing for TreppMCP, Trepp states that it is continuously extending the connector across all three of its layers, which are data, knowledge and analytics. New tools plug into the same framework as the existing ones, in which every tool shares a consistent schema and common identifiers. Trepp's stated consequence is that "the workflows you build today carry forward as coverage deepens."